**Q: I'm new to all this, so bear with me. If I run the audit piece of the Token Efficiency Audit plugin, what is it actually supposed to look for?**

That piece is the component named `token-efficiency-audit`. According to the plugin's Claude marketplace listing, it runs a comprehensive token-efficiency audit on Claude usage patterns and identifies three kinds of problem. The first is input/output token waste, which covers both the text sent to the model and the text it writes back. The second is context-window inefficiency, the context window being the text the model can work with at one time. The third is low cache-hit rates, meaning that cached content is seldom reused. The listing adds that the component surfaces 11 standard optimization patterns.